Moving an agent from Claude Haiku 4.5 or Claude Sonnet 4.5 to any other model means that the Claude API stops injecting context awareness tags, the automatic notices about total and remaining context. Those two models are the only recipients. If the agent should still work against an explicit budget, the developer needs a model with support for task budgets, a feature that is in beta.